**Finding a session by name or task in the agents view**

Looking for a particular session in Claude Code's agents view got a dedicated filter in version 2.1.287. Results are checked against both session names and tasks. With that release, matches became visible even in sections that are collapsed, and Enter jumped into the first one. The filter is typed as `n:` followed by the text to match, written `n:<text>`.